Listing a Model Context Protocol (MCP) server's tools gives you definitions, while a self-hosted sandbox worker in Claude Managed Agents (beta) needs tools it can run. The Anthropic SDK bridges that gap, provided an MCP SDK is installed next to it. The functions that do the conversion are called client-side MCP helpers. Python's is `async_mcp_tool()`, found in `anthropic.lib.tools.mcp`; TypeScript's is `mcpTools()`; Go's is `mcp.NewBetaTools()`.